**Q: Skeptical here. If Claude fails at low effort and I rerun at higher effort, I've paid twice. How can that beat one expensive run?**

You pay twice only for the tasks that fail. In Anthropic's coding runs, running everything at a low effort setting and re-running just the failures at a higher one cost a little over half as much as running everything at the higher setting. That figure already counts the failed cheap attempts. Pass rate held level with the higher setting or slightly beat it.

The approach needs tests, a checker or a validator to identify failures. Add the checker's cost to your own estimate and expect doubled wall-clock time on failures. The figure is directional, so measure it on your model and workload.